**Planning memo: one spend dashboard for three kinds of Claude organization**

Our dashboard will read `GET /v1/organizations/analytics/usage` (token and request counts) and `GET /v1/organizations/analytics/cost` (USD). These beta usage and cost analytics endpoints work for all three organizations we run, but each needs its own connector.

**Claude Platform on AWS.** Requests pass through Amazon's gateway, signed with the user's AWS credentials; neither Admin API keys nor OAuth tokens are usable. The IAM actions `ListAccountUsage` and `ListAccountCost` authorize the calls, and each request covers only the workspaces in its endpoint's region. Besides analytics, the Admin API offers only workspace, CMEK (customer-managed encryption key) external-key and telemetry destination endpoints here. The panels we sketched for members, workspace members, invites, API keys and rate-limit reports have no endpoint, and both legacy reports (usage and cost) are absent.

**Claude Models on Google Cloud (Anthropic managed).** Calls go to the organization-level base URL with Google Cloud credentials. The caller gets `roles/claude.admin`, since no other predefined role grants these endpoints' permissions. The legacy usage report, `GET /v1/organizations/usage_report/messages`, is reached the same way. A legacy cost report does not exist on this platform.

**Claude Enterprise (claude.ai).** The primary owner creates a scoped key in claude.ai, with `read:analytics` for these reads. Scoped keys also reach members, invites, groups and group members (read and write), custom-role reads, spend limits and the Claude Enterprise Analytics API, which current SDK releases place under `client.beta.organization`.

**Limit on history.** The analytics endpoints start at 2026-01-01 and look back at most 456 days. On Google Cloud the legacy usage report, which has no date floor, covers older usage. On Claude Platform on AWS there is no legacy report to fall back on.